`Addinteraction` is the operation ID of the Zoom Quality Management API call summarized as "Add an interaction":

```
POST /qm/interactions
```

Of the six operations that the Zoom plugin's `quality-management.md` reference lists (in Anthropic's knowledge-work-plugins repository), this one alone uses a method other than GET. The two remaining Interactions operations are GET requests, and so are all three operations under the Evaluations tag.